Lucía is building an internal dashboard that shows how Claude Code is set up for each team at her company. She wrote one display function for a single team's settings and reused it for the overview, and her type checker now complains that the overview entries are a different type.

The checker is right. In the Anthropic Python SDK's beta organization API, `client.beta.organization.claude_code.managed_settings.rbac_groups.list(**params)` sends GET /v1/organizations/claude_code/managed_settings/rbac_groups and returns `SyncPageCursor[BetaClaudeCodeRBACGroupManagedSettingsSummary]`. Those entries are summaries of Claude Code managed settings for RBAC (role-based access control) groups. By contrast, `retrieve(rbac_group_id)` returns `BetaClaudeCodeRBACGroupManagedSettings`.

```python
def load(client, rbac_group_id, **params):
    groups = client.beta.organization.claude_code.managed_settings.rbac_groups
    summaries = groups.list(**params)
    settings = groups.retrieve(rbac_group_id)
    return summaries, settings
```

Lucía annotates her overview code with the summary type and calls `retrieve` when the dashboard opens one group.